**I figured Zoom's `phone:master` scope was just for voice calls, so texting and faxing would fall outside it. Am I wrong?**

Yes, SMS and fax APIs are part of what `phone:master` covers. The classic OAuth scopes reference in the Zoom plugin for Claude (anthropics/knowledge-work-plugins) ties this scope, which views and manages all sub accounts' Zoom Phone information, to "Get user's SMS sessions", "Get SMS session details" and "Sync SMS by session ID". It also lets an app list and update the opt statuses of phone numbers assigned to an SMS campaign. Fax is handled by "Upload fax file" and "Send fax". Two usage reports are included too: "Get fax charges usage report" and "Get SMS/MMS charges usage report".